`whiteboard:read:export` is a granular OAuth scope for Zoom Whiteboard. It appears in granular-scopes.md, a reference in the oauth skill of the partner-built Zoom plugin in Anthropic's knowledge-work-plugins repository, which pairs each Zoom API endpoint with its scope strings. The reference lists this scope and its variant `whiteboard:read:export:admin` for two endpoints: "Download whiteboard export" and "Get whiteboard export generation status". Producing an export in the first place is a write operation, and "Create whiteboard export" uses `whiteboard:write:export` or `whiteboard:write:export:admin`.